**Asking the hosted research agent a question over HTTP**

Once the Claude Agent SDK research agent (Python) from the "Hosting your agent" cookbook is running in Docker, you talk to it by naming a conversation yourself and posting `{"prompt": ...}` as JSON. Any caller who reaches the server is trusted, because checking identity is the job of a gateway placed in front of it, not of the server. The endpoint is `/sessions/{session_id}/messages`, shown here with `demo-1` as the chosen name:

```bash
curl -N -s -X POST http://localhost:8000/sessions/demo-1/messages \
-H 'Content-Type: application/json' \
-d '{"prompt":"..."}'
```